**`claude-mythos-preview` has "preview" in its name. Can it still stream thinking summaries?**

*Q: We're trying Mythos and Fable models on Claude Platform. I'd guess the preview one is excluded from showing a streamed summary of its reasoning. Which IDs work?*

It's included. Streaming thinking summaries supports four Mythos models: `claude-mythos-preview`, `claude-mythos-5`, `claude-mythos-5-1` and `claude-mythos-5-2`. Three Fable models are supported as well: `claude-fable-5`, `claude-fable-5-1` and `claude-fable-5-2`. The feature shows people how Claude reached an answer by streaming a summary of its thinking and then the reply, and a request asks for the summary by setting `display` to `"summarized"` inside the `thinking` parameter.